**Who can change "Allow access to the MCP connector", and how fast it acts**

**Allow access to the MCP connector** is an organization-wide switch for Claude's MCP connector, the beta feature that lets Messages API requests reach remote Model Context Protocol (MCP) servers. An organization admin changes it on the **Capabilities** page of the Claude Console, at https://platform.claude.com/settings/capabilities. Its default position is on. Once the admin flips it, the new value can need as long as an hour to take effect. The switch exists on the Claude API, Claude Platform on AWS, and Claude Models on Google Cloud (Anthropic managed).